**I never set `access` on my memory store resource, figuring Managed Agents would default to the cautious option. Then the agent deleted a file. Bug?**

That is the expected behavior. When `access` is omitted from a `memory_store` entry in a Claude Managed Agents session's `resources[]`, it defaults to `"read_write"`, which lets the agent create, edit and delete files in the store. To restrict it, set `"access": "read_only"` when you create the session.

How that restriction is enforced depends on the sandbox. On cloud sandboxes, the mount is read-only at the filesystem level. On self-hosted sandboxes, the worker's `write` and `edit` tools and the upload path enforce it instead, and `bash` can still alter the local copy. Memory stores are in public beta.